**What if the agent omits optional tool inputs in the fraud-review cookbook?**

*Several fields aren't in the `required` lists of the custom tool schemas. Won't my handlers hit a KeyError?*

They won't, because the host-side Python handlers in the Claude Managed Agents and MongoDB Atlas cookbook read optional fields with `inp.get(...)` and a fallback, where `inp` is the tool input. The relevant expressions are:

```python
inp.get("k", 5)
inp.get("confidence", 0)
inp.get("risk_factors", [])
inp.get("escalated", False)
```

For `hybrid_search_similar_frauds`, a missing `k` means 5 precedents are retrieved. For `record_decision`, `confidence` falls back to 0, `risk_factors` to an empty list and `escalated` to False. Fields such as `transaction_id` and `decision`, which the schemas mark as required, are read by direct indexing, as in `inp["transaction_id"]`.